The federal plausibility bands in Anthropic's legal-clinic plugin, rough ranges that are loaded alongside any state's bands, put a federal civil answer at about 21 days after service. If service is waived, the figure is 60 / 90 days. The cited rule is FRCP 12(a), to be confirmed by service method. A motion to dismiss or other Rule 12 motion, filed in lieu of an answer under FRCP 12(b), has the same window as the answer.